**Q: Does using the Claude API skill for evals mean throwing away the homegrown runner our team has maintained for a year and switching to `runner-scaffold.mjs`?**

Keep your runner. The scaffold is meant for projects that have nothing to adapt. Your existing runner does need a check before the hillclimb loop (the rounds that add variants `v1`, `v2` and onward) begins, to confirm that it has the same properties as the scaffold. Look for flags to choose the variant, model and reps (repetitions per case), resume, backoff, a per-case time ceiling, a failure sidecar, and a harness-integrity gate, which is a sha check that refuses to run on changed files until the user re-approves. Do this check before the loop starts, not partway through it.